**Q: Autocomplete shows `Citations` on two different Anthropic Go SDK types. Same thing or not?**

They are two fields with one name, on opposite sides of a Claude API call. On the request, `SearchResultBlockParam.Citations` is a setting that enables citations for a search result block, the block that carries text you retrieved. On the response, each `TextBlock` has its own `Citations`, which holds the cited text.

```go
// Request side: enable citations
result := &anthropic.SearchResultBlockParam{
    Source:    "https://docs.example.com/auth",
    Title:     "Authentication",
    Content:   []anthropic.TextBlockParam{{Text: "Send the API key in the Authorization header."}},
    Citations: anthropic.CitationsConfigParam{Enabled: anthropic.Bool(true)},
}

// Response side: read the cited text
for _, block := range response.Content {
    switch variant := block.AsAny().(type) {
    case anthropic.TextBlock:
        fmt.Println(variant.Text, variant.Citations)
    }
}
```

Here `response` is the value that `client.Messages.New` returns. You write the first field and read the second.